A production engineer runs four identical molding machines. One is down with a fault that two of the others had earlier, and its own history holds a single note that appears nowhere else. She asks which of these records count as evidence.

Both do, under the breakdown-diagnosis skill in Anthropic's Claude for Manufacturing plugin. Its template check groups close-out notes, the free text technicians write on work orders, by exact text to separate clicked defaults from real observations. The same failure recurring on siblings of the same model is exactly what the skill's sibling search is for, so it is cited as a fleet pattern for that model, with the work orders named. A note that appears only once is that asset's own evidence and is cited as such. Only identical text across different makes is treated as a template.